Someone who wants FactSet's financial data and analytics available inside Claude can get them through a set of AI-powered tools offered in the Claude marketplace. The way to set this up is the button labelled "Add to Claude", which appears on the marketplace page for the connection. That page is titled FactSet AI-Ready Data.